**The dedicated CA rule in "Your own server certificate"**

A dedicated certificate authority (CA) is one that serves the tunnel only, and the "Your own server certificate" option of a Claude Enterprise MCP tunnel calls for one. The reason involves the connect token, the credential that the tunnel client reads to connect. Anyone who holds such a token and can obtain a certificate for your tunnel domain from your CA can impersonate your proxy. The option carries a second duty: the deployment includes neither a setup component nor a renewal job, so renewing the server certificate before it expires falls to you.